Every month Giorgi, who runs the office of a haulage firm in Georgia, gets fuel-related invoices from suppliers. Most match what his drivers received, but now and then one looks wrong. He wants to look them over and accept or refuse each one by asking Claude in ordinary words.

Waybill.ge, a plugin in the Claude marketplace that connects Claude to a company's financial systems in Georgia, handles these documents. Its listing says that users can view petroleum special invoices and confirm or reject the ones they receive. Giorgi could ask Claude to show the petroleum special invoices, read through them, and then tell it which received invoice to confirm and which to reject. The confirm and reject actions are described for invoices that the user receives. The listing names three actions for this invoice type: viewing, confirming and rejecting.